A request for files or projects sent to Claude's Compliance API with a key that begins `sk-ant-admin01-` comes back as 403 Forbidden. Those endpoints need scopes that the key cannot hold, since its Compliance API access stops at the Activity Feed, Safety Cases, and Safety Notices. The last two also depend on timing: the Safety Cases API must have been available to the organization when the key was made. These limits belong to the Console Admin API key.